**Is there somewhere in the Zoom plugin for Claude that tells me which OAuth scope each Zoom endpoint needs?**

Yes. The Zoom plugin lives at `partner-built/zoom-plugin` in Anthropic's knowledge-work-plugins GitHub repository, and its file `skills/oauth/references/granular-scopes.md` maps Zoom API endpoints to their granular OAuth scopes.

Several groups follow one pattern: the Zoom Events Tickets, Video On-Demand and Video On-Demand Registrations endpoints, and the Zoom Mail Drafts, History, Labels, Mailbox, Messages, Messages.Attachments and Settings endpoints. Each of those endpoints lists two scopes, a base scope and the same string ending in `:admin`. Getting a specified email, for instance, lists this pair:

```
email:read:msg
email:read:msg:admin
```